# Pairing session: a tainted service account

Two engineers look at an `anthropic_service_account`, managed on the Claude API with the Anthropic Terraform provider. Terraform has marked it as tainted, so the next apply would replace it.

```hcl
resource "anthropic_service_account" "builder" {
  name = "builder"
  # other arguments omitted
  lifecycle {
    create_before_destroy = true
  }
}
```

**Priya:** The plan shows no errors. Shall I apply?

**Tomás:** Not yet. This type has `deletion_protection`, which blocks destroying or replacing a resource and is on by default. The provider catches a replacement at plan time when a configuration change causes it. Tainting is different, and so are `-replace` and `replace_triggered_by`. Terraform never tells the provider about those, so the apply fails even after a clean plan.

**Priya:** A failed apply sounds harmless.

**Tomás:** It may not be. Before it stops, the apply can destroy resources that depend on the protected account.

**Priya:** Then I'll add `deletion_protection = false` and let the replacement run with it.

**Tomás:** One apply can't do both. The provider reads that setting from state, so protection has to be off before the apply that replaces the account begins.

**Priya:** Once it's off, is anything else in the way?

**Tomás:** The name. With `create_before_destroy`, a forced replacement creates the new account first and archives the old one afterward. At the moment of creation there would be two unarchived accounts called `builder`, and unarchived service accounts can't share a name. The create step fails.

**Priya:** So in the apply that does the replacement, I set a different value.

```hcl
name = "builder-2"
```

**Tomás:** Yes. Protection goes off first, and the new `name` goes in with the replacement.